`.../invoke/v1/messages` is an example of how a request URL ends on Claude Models on Google Cloud (Anthropic managed): the last part is a Claude API path, the host is `claude.googleapis.com`, and your workspace ID appears in the URL. The suffixes `:rawPredict` and `:streamRawPredict` end URLs on the other offering, Claude Models on Google Cloud (Google managed).

```text
.../invoke/v1/messages   Anthropic managed
:rawPredict              Google managed
:streamRawPredict        Google managed
```